An HTTP 400 response to an attempt to archive a federation issuer (an external OIDC identity provider registered with a Claude API organization) can mean that a federation rule still depends on it. One non-archived rule that references the issuer is enough to block the operation. The rejection comes from the beta Archive Federation Issuer endpoint, `POST /v1/organizations/federation_issuers/{federation_issuer_id}/archive`, and the condition concerns live rules only.